A solar installer's quoting assistant runs a roof-shading analysis that takes minutes. Its Python loop is carefully built: it tracks running jobs, holds `wait` calls and posts late results. When the product owner asks for a beta feature of the Claude API, the developer estimates a week for a second, parallel loop.

No second loop is needed. The existing one uses async tools on the Messages API, which depend on the `status` field of a `tool_result` and on the wait tool. In the Python and TypeScript SDKs, the beta types include both. Only two things in the program change: the `create` call and the type names.

`client.messages.create` becomes `client.beta.messages.create`, sent with the chosen feature's beta header. A type such as `ToolResultBlockParam` becomes `BetaToolResultBlockParam` in Python, or `Anthropic.Beta.BetaToolResultBlockParam` in TypeScript. Job tracking and wait handling stay as written. The header belongs to the added feature, since async tools need none.